**When a Claude Academy record disappears between two requests**

A member leaves the organization, or deletes their Claude Academy data, and a course progress record that appeared in an earlier response may be gone from the next one. No notice accompanies the removal, so code should not assume that a record seen once will keep appearing. Those two events are examples, not a complete list of causes. This is how Academy Enrollments behave in List Academy Enrollments, the Claude API's beta `GET /v1/organizations/academy/enrollments` endpoint for Claude Enterprise organizations (unavailable with HIPAA readiness enabled and to Claude Platform, or Claude Console, organizations).